Cyera's marketing leadership, preparing for an event in New York, queried all of Salesforce for the tri-state area, covering every opportunity and every contact. Joe Tustin, Cyera's Principal Technologist for Applied AI, gave this as an example in Anthropic's Q&A on the company's use of Claude. The team built a list of 3,500 people who fit the target demographic and reached out to every salesperson with their list. Tustin said confirmations went from maybe 105 to over 400 in one day.